`user_ids[]` shows how list query parameters are written in the Claude Enterprise Spend Limits API. The format is bracket notation: the parameter name, followed by `[]`, appears once for every value in the list. A query for two members looks like this:

```text
user_ids[]=user_01AbCdEfGh&user_ids[]=user_01JkLmNoPq
```

The API's other list parameters, such as `status[]`, `period[]` and `actor_ids[]`, are serialized the same way.